**Is there a rule of thumb for which Claude tool uses get traced by what?**

*Our agent mixes several kinds of tools, and I can't predict which will show up in OpenTelemetry.*

Ask where the tool runs. The Claude API traces the tools that it runs itself, and the Anthropic SDK traces the ones on your side:

| Tool | Recorded by |
| --- | --- |
| Server tools, run by the API | API tracing |
| MCP connector tools, run by the API | API tracing |
| Client tools, run by the tool runner | SDK tracing |
| Tools in a self-hosted sandbox | SDK tracing |

Neither kind of tracing captures the other's two rows. An agent that uses all four kinds of tool needs SDK tracing and API tracing set up together, and that combination requires the Admin permission.